A data engineer wants Claude to check a GitLab pipeline. Out of habit from her own scripts, she is about to paste an access token into the chat so that Claude can attach it to the request.

With the Claude Tag GitLab connector on in her channel, there's no need. The admin saved the token in the connector, and it's auto-injected on every API request to the GitLab host. Agent Proxy handles the injection at the network boundary, outside the sandbox. She only gives Claude the full project URL and asks for the pipeline status.

The injection covers API requests. The token doesn't authenticate git, so cloning a private project or pushing to any project over HTTPS still fails. For self-managed GitLab, the admin adds the hostname under **Advanced > Allowed websites**.